A crossword app shows solvers an agent's progress as it drafts hints. Now and then the feed starts partway through, with the opening activity absent. The TypeScript client posts the request to its Claude Managed Agents session and only afterwards begins listening.

The order is the cause. An agent may process the kickoff message and emit its first events before the consumer is attached. The SSE stream has no replay, so those events are missed. Always open the stream first, send second, and then iterate:

```ts
const stream = await client.beta.sessions.events.stream(session.id)
await client.beta.sessions.events.send(session.id, {
  events: [{ type: 'user.message', content: [{ type: 'text', text: 'Write hints for today' }] }],
})
for await (const event of stream) { /* ... */ }
```

A connection that drops later is a separate problem. Reconnecting without loss means opening the stream again, reading the history with `events.list()`, and deduplicating on event ID.